A bioinformatics developer opens the cluster folder of a binder design project looking for the script that submits jobs to the scheduler, and finds none. She suspects a file is missing.

Nothing is missing. Route B of Binder Gauntlet, the plugin in Anthropic's anthropics/life-sciences repository, runs each GPU step as a cluster batch job, and its README says there is "deliberately no wrapper script here." The authors give their reasoning: a site's platform team already has conventions for GPU jobs, and a Claude Code session that calls `kubectl` and `sbatch` directly, under the rules the README sets out, adapts to those conventions faster than a tool of theirs would. What the README supplies instead is a cluster-side checklist, one example manifest per object, and those rules for the session.